**How to Set Up Atlas Resources With the MongoDB Atlas Plugin for Claude**

The MongoDB Atlas plugin in the Claude marketplace manages Atlas infrastructure. Its listing says it can create and upgrade clusters, manage database users and IP access lists, and inspect cluster metadata across your projects and organizations. The steps below give one possible order of work and pair each task with the listed tools whose names match it.

1. **Find where to work.** Ask Claude which organizations and projects you have. The relevant tools are `atlas-list-orgs` and `atlas-list-projects`. If you want a new project, the list includes `atlas-create-project`.

2. **See what already exists.** Use `atlas-list-clusters` for the clusters and `atlas-inspect-cluster` for a closer look at one of them.

3. **Create a cluster.** Two creation tools are listed: `atlas-create-cluster` and `atlas-create-free-cluster`.

4. **Add a database user.** The pair for this task is `atlas-list-db-users` and `atlas-create-db-user`. Listing first shows which users are already there.

5. **Handle the IP access list.** The plugin offers `atlas-inspect-access-list` and `atlas-create-access-list`.

6. **Change the cluster later.** When the cluster needs an upgrade, the tool is `atlas-upgrade-cluster`. Pausing and resuming share a single tool, `atlas-pause-resume-cluster`.

Taken together, these steps use six cluster tools, two tools for database users, two for access lists, and three for organizations and projects. Every one of them carries the `atlas-` prefix.